`example-skill`, the reference skill in the example-plugin of Anthropic's claude-plugins-official repository, states its own trigger conditions in the `description` field of its SKILL.md file:

```yaml
description: This skill should be used when the user asks to "demonstrate skills", "show skill format", "create a skill template", or discusses skill development patterns. Provides a reference template for creating Claude Code plugin skills.
```

Below the frontmatter, the body of the file adds that the skill applies when a request involves creating or understanding plugin skills, or a need for a skill template or reference.